**Remote Control `/poll` rate in Claude Code 2.1.70**

The `/poll` rate of Remote Control, a Claude Code feature, was reduced in version 2.1.70 to once per 10 minutes while connected. Before that release, polling happened every 1–2 seconds. According to the Claude Code changelog, the change cut server load by about 300×. Reconnection was unaffected, because a loss of the transport immediately wakes fast polling.